**Design note: tool definitions that change mid-conversation**

*Problem.* Our agent calls the Claude API on Claude Fable 5.2, a model with preserved thinking. Each thinking block is bound to the `tools` set that preceded it, so editing a tool invalidates later reasoning. Two events in our product edit tools: a description gets revised under the same name, and a connector returns a different tool list after reconnecting.

*Why the obvious mechanism falls short.* The `mid-conversation-tool-changes-2026-07-01` beta offers `tool_addition`, but it points to a tool by reference. It has no way of saying that an existing tool now carries different text, and the re-listing connector has no natural append-only form under it either.

*Option A: rename.* A strictly append-only route does exist under that beta. We would declare the revised tool under a fresh name with `defer_loading: true`, announce that name with `tool_addition`, and retire the previous name with `tool_removal`.

*Option B: freeze.* We store each tool's text for the conversation and replay it unchanged until the conversation ends. The description can go stale, but the thinking remains valid. This is simpler than renaming, and it is the recommended approach wherever the `inline-tools-2026-09-15` beta is not available.

*Option C: send by value.* Where `inline-tools-2026-09-15` is available, the changed definition is sent by value instead.

*Platforms.* Amazon Bedrock, Claude Platform on AWS, Google Cloud and Microsoft Foundry run the check as well, so those deployments face the same problem. A platform that offers one of these betas uses the same name for it, and each beta's own page lists where it is offered. We confirm availability per deployment before choosing.

*Decision.* Use option C where the beta is offered and option B everywhere else.